Claude Code hooks, the user-defined shell commands that run at specific lifecycle points, execute in non-interactive shells. The shell profile can still be sourced, though. Git Bash does so, and so do some configurations, for example `BASH_ENV` pointing at `~/.bashrc`. Whatever the profile prints goes to stdout before the hook's own JSON. Unless the hook is async, Claude Code then reads output that doesn't start with `{` as plain text and ignores the JSON.